**Input-token levers the example agent skipped**

Sending fewer input tokens, cache pre-warming and message threads are three input-token levers on the Claude API. The Claude Cookbook's latency optimization guide (November 2, 2026) ruled out all three for its example agent. Trimming input had little room because most of the prompt was the policy manual that the tasks needed. Pre-warming the prompt cache didn't matter because the prompt was too short. Message threads, which avoid resending the conversation, save a little per call, and the agent's tasks took too few calls for that saving to add up. Each reason is specific to that workload.